Claude Tag Bundle plugin updates overwrite the entire list that the Bundle loads into Claude's Slack sessions. Any plugin omitted from the request is removed, even one that someone added in claude.ai after your read. Sending an empty list clears every plugin. Build each request from a fresh read with one ID added or omitted. Entries that don't load can be sent back. This is how the Claude Tag API (beta, Claude Enterprise only) behaves.